A treasury analyst wants to see individual movements of funds rather than totals, and he is unsure how much detail each TRES Finance export carries.

The tres-report-advisor skill in the TRES Finance plugin for Claude Code lists four transaction-level reports, each with the API type used to generate it programmatically. Transaction Ledger (`BASIC_RAW_TRANSACTIONS`) is the basic list, with sender, receiver, amount and chain. Realized Gains & Losses (`EXTENDED_RAW_TRANSACTIONS`) gives transactions together with cost basis and realized gains. Cost Breakdown (`COST_BREAKDOWN_RAW_TRANSACTIONS`) gives transactions with a per-lot breakdown of COGS, the cost of goods sold. Rollup Breakdown (`ROLLUP_BREAKDOWN`) shows the individual transactions behind a rollup entry, meaning an entry that aggregates several transactions.

If the analyst only needs who sent what to whom and on which chain, Transaction Ledger is the match.